**Q: Can I put length limits and a prefilled value on a text box in an MCP elicitation form?**

Yes. Text fields in a form-mode `elicitation/create` request, which an MCP server sends to collect user input through the client, use `StringSchema`. In specification 2026-07-28 its single required field is `type: "string"`. The optional ones are `title`, `description`, `minLength`, `maxLength`, `format` and `default`. This email field uses all of them:

```json
{
  "type": "string",
  "title": "Display Name",
  "description": "Description text",
  "minLength": 3,
  "maxLength": 50,
  "format": "email",
  "default": "user@example.com"
}
```

`minLength` and `maxLength` are numbers that set your limits, while `default` is a string.